During a load test of an audiobook-blurb writer, a Go developer saturates the Claude API with requests marked for US inference and starts getting 429 errors. Her test script then switches the remaining requests to the global setting, expecting a fresh allowance, and the errors continue.

That result is expected. Claude API rate limits are shared across all values of the `inference_geo` parameter, so a request sent with `inference_geo: "us"` and one sent with `inference_geo: "global"` draw from a single pool. Changing the value adds no capacity. Her throttle should count both kinds of request together against one limit.

In her Go code the parameter appears as `InferenceGeo`, which is also the C# spelling. Java and PHP write it as `inferenceGeo`. The organization's current limits are listed on the Rate limits page in the Claude Console.